**How Claude Code parses `--bg` and `--background` (v2.1.299)**

`--bg` and `--background` are the Claude Code flags for starting a background session, a conversation that runs without a terminal attached and appears in agent view (research preview). Version v2.1.299 tightened their parsing. Claude Code began treating either one as the flag only when it came before any bare `--` separator and outside another flag's value, and it refused an ambiguous position instead of guessing. Previously, a prompt or reply of `--bg` or `--background` sent to a background session could be mistaken for the flag, which could start new background sessions repeatedly instead of delivering the text.